When a screening is cancelled, a cinema chain pays ticket holders back through a tool that its developers wrote. The first draft lets the agent supply the card to credit along with a note saying that the manager agreed.

For a Claude Managed Agents session (beta, header `managed-agents-2026-04-01`) with async tools, where the agent calls tools from scripts and keeps working while an approval waits, the draft trusts the wrong party. A custom tool that takes a risky step should rely on the chain's own data in two places. Approval records are filled from the approver, here the manager, and never from anything that the agent sends. The step's values also come from the chain's records.

In the redesign, the refund tool accepts only the refund's ID. Its code looks up the payee, checks the manager's approval record and pays only if the approval is there.